A Windows administrator at a county library system has a batch file that fetches the inference credential for Claude Desktop on 3P, the third-party mode of Claude Desktop. He passes it a branch name through `inferenceCredentialHelperArgs`, the key that gives arguments to the credential helper script, one per entry. His comparison against `north` never matches, and when he inspects the value it reads `"north"` with quotation marks.

This is expected. A Windows `.cmd` or `.bat` helper script receives each argument in double quotes. Reading the first argument with `%~1` strips them:

```bat
@echo off
set BRANCH=%~1
```

After that change, `BRANCH` holds `north` without quotes. He keeps secrets out of these arguments, since the diagnostic report and other processes on the device can see them, and he keeps the script's standard output limited to the token or the token-and-headers JSON.